**I figured `helm uninstall` would clean up all the Managed Agents sandbox pods for me. Is that enough?**

It isn't. In self-hosted Claude Managed Agents on Kubernetes, the dispatcher creates sandboxes for sessions, and `helm uninstall` doesn't stop those. They also lose their network access once the chart is gone. Delete the sandboxes first and uninstall the charts afterward.

Two more items need your attention during a teardown. If Argo CD or a similar tool manages the deployment, switch off its automated sync permanently. Also check your storage class's reclaim policy: with `Retain`, the disks behind the deleted volumes remain until you delete them yourself.